`end_turn` and `budget_reached` are two stop reasons with which a thread can sit idle in Claude Managed Agents (beta), and a `user.interrupt` aimed at a thread in either state is a no-op. A terminated thread is different: naming one in the interrupt's `session_thread_id` returns a 400 error. One idle situation does react to an interrupt, namely a session on a self-hosted environment whose worker failed its claimed work item, where the interrupt re-queues that work.